Adjectives in a demand letter are "the draftsperson's tell that the facts are thin," according to Anthropic's claude-for-legal repository. A sentence like "You repeatedly and improperly sent X" therefore loses to one that gives a date and an act, as in the sample "On March 14, 2026, you sent X." The preference for specific facts over descriptive words is one of the drafting rules that the litigation-legal plugin's `/demand-draft` skill gives Claude.